**Why denying `Read(.env)` doesn't stop a mod**

A `Read(.env)` deny rule in Claude Code doesn't keep that file away from a mod, which is a plugin executing code with its installer's permissions. The mod can open it using `$.fs.read` or launch a program to do the reading, since a mod's own `$.fs` and `$.process` calls can bypass both `PreToolUse` hooks and permission rules. Administrators have two remedies: prevent the user's mod from loading, or deal with its calls in a policy mod.